**How to prepare and install the MCP Tunnels Helm chart**

MCP Tunnels (private beta) connects Claude to MCP servers in a private network. Helm on Kubernetes is the deployment method recommended for most customers: it automates tunnel provisioning and certificate renewal, and it stores credentials as Secrets. The chart is a reference deployment that you adapt to your organization's security requirements.

**1. Download the default values.** Comments in the file explain each field.

```shell
helm show values \
oci://us-docker.pkg.dev/anthropic-public-registry/charts/mcp-tunnel \
--version 0.1.0 > values.yaml
```

**2. Add routes.** Put at least one route under `gateway.config.routes` in `values.yaml`. A route maps a subdomain prefix to the URL of an upstream MCP server.

**3. Render and inspect the manifests.** The chart needs `api.token` in order to render, but `helm template` never calls the API, so a placeholder is enough.

```shell
helm template mcp-tunnel \
oci://us-docker.pkg.dev/anthropic-public-registry/charts/mcp-tunnel \
--version 0.1.0 \
-n mcp-tunnel \
-f values.yaml \
--set api.token=placeholder > rendered.yaml
```

Review `rendered.yaml` the way your organization vets third-party manifests.

**4. Install.** Store your real Tunnels API token in an environment variable first. A dedicated namespace is recommended for isolation.

```shell
# Paste your API token (input is hidden)
read -rs API_TOKEN && export API_TOKEN

helm install mcp-tunnel \
oci://us-docker.pkg.dev/anthropic-public-registry/charts/mcp-tunnel \
--version 0.1.0 \
--namespace mcp-tunnel --create-namespace \
-f values.yaml \
--set api.token="$API_TOKEN"
```

Revoke the token once the install completes. Helm records it in the release history, and Kubernetes Secrets are not encrypted at rest by default, so it stays recoverable from the cluster until revoked.